**Q: Can I run the Sales plugin's commands in Claude before hooking up any integrations? I assume yes.**

You assume correctly. Every command in the Sales plugin for Claude works standalone, relying on web search and the input you supply. That includes `/call-summary`, `/forecast` and `/pipeline-review`, so none of them requires a connected system in order to run. Integrations still make a difference. The plugin's Claude marketplace listing says each command "gets supercharged when you connect your CRM, email, and other tools," meaning the commands become more capable once those connections are in place. A CRM here is a customer relationship management system.